Reviewing a colleague's pull request, an infrastructure engineer at a publishing house sees a tool written as "Web_Search" in a list and wonders whether the capital letters matter. They do.

The change edits an `anthropic_beta_agent` resource, the Anthropic Terraform provider's definition of a Claude Managed Agents agent. Under `web_fetch.url_sources.server_tool_results`, the `only.tools` list names tools whose results contribute fetchable URLs, and the `except.tools` list names tools whose results do not. Every entry in either list requires a `name` string. That name is compared exactly, so upper and lower case letters are different, and "Web_Search" is not the same as "web_search". Since each name must be "web_search" or "web_fetch", she asks for the lowercase spelling:

```terraform
# under tools.agent_toolset_20260401.configs.web_fetch.url_sources
server_tool_results = {
  only = { tools = [{ name = "web_search" }] }
}
```